Owning the storage and reviewing the findings still leaves detection in Anthropic's hands. An organization whose Claude safety data sits in its own cloud account might ask whether it can also supply the classifiers that screen requests, and the answer is no. Anthropic's automated safety monitoring does the checking, and there is no option to add customer-built classifiers. This holds for Enterprise Frontier Safeguards (EFS), Anthropic's Zero Data Retention offering, which is in beta.